**Q: I pushed an MDM profile to every laptop, but Claude Code cloud sessions seem to ignore it. Did I configure something wrong?**

Probably not. A Claude Code cloud session running in an Anthropic-hosted environment doesn't read the MDM profile or the `managed-settings.json` file on anyone's device. Those two mechanisms are endpoint-managed settings, meaning the policy is stored on the developer's device.

To govern Anthropic-hosted cloud sessions, deliver the policy through server-managed settings, which Claude Code fetches instead of reading from the device. Your MDM profile keeps working for Claude Code on the laptops themselves, but cloud sessions in Anthropic-hosted environments have to get their policy from server-managed settings.